**Q: The Kolena plugin in the Claude marketplace is an Anthropic-built plugin, right?**

No, Kolena makes it. The listing in the Claude plugin marketplace names Kolena as the plugin's maker. Anthropic's name appears on the listing in a different role: the plugin carries the label "Anthropic verified." Both things are true at once, so the plugin is Kolena's own product and is marked as verified by Anthropic. It is the plugin that lets you run documents through your Kolena Agents from a conversation, follow processing, and read the results under your own Kolena sign-in and permissions.